**Can I reuse a hostname after archiving an MCP tunnel?**

*My plan was to archive our old MCP tunnel to free up its hostname, then create a fresh tunnel that picks up the same name. That works, right?*

It won't. When you archive an MCP tunnel through the Claude Tunnels API (`POST /v1/tunnels/{tunnel_id}/archive`), its hostname is retired and never re-allocated. Archiving doesn't return the name to a pool, so no later tunnel, yours included, will receive it. Because archival is also irreversible, you can't recover the hostname by restoring the old tunnel. If anything still relies on that hostname, hold off on archiving. The Tunnels API is in research preview and needs the `anthropic-beta: mcp-tunnels-2026-06-22` header.